A core facility manager is standardizing output from several instruments. On her desk are a table of integrated peaks, a histogram of cell sizes, spectra with the baseline corrected, and a fitted standard curve. She asks where each one should land.

All four count as processed data in the field classification guide of the instrument-data-to-allotrope skill, found in the Bio-Research plugin of anthropics/knowledge-work-plugins. Processed data, in this guide to the Allotrope Simple Model (ASM), means results from data processing algorithms. Two items have named fields: integrated peak results go in `peak-list`, and cell size histogram data goes in `cell-diameter-distribution`. For the other two the guide lists a location rather than a field name. Baseline-corrected data, such as corrected spectra, and fitted curves, such as a standard curve fit, go in the `processed-data-document`.